**Q: Rating my own project's impact feels a bit vain. Someone said the bio-research plugin's Optimization Function Selection skill addresses that directly and says ego isn't the point. True?**

True. The skill, part of the scientific-problem-selection skill in Anthropic's knowledge-work-plugins repository, closes with a reminder on exactly this: "Impact assessment isn't about ego—it's about ensuring work matters in the way the scientist wants it to matter." The exercise has a scientist name an evaluation framework and score the project on its two axes, and the stated purpose is to match the work to the scientist's own idea of what makes it worthwhile. The same closing note adds that explicit framing prevents years of misalignment.